**A dot on the side panel button**

A dot on the side panel button at the top right of a Claude Code project means that one of its threads is waiting on you. A project (public beta on Pro, Max, Ultra, Team, and Enterprise plans) is one ongoing conversation where Claude starts a thread for each task. The dot appears while the panel that tracks those threads is closed, and clicking the button reopens it beside the conversation. That panel is the Overview pane. A brand-new project shows it open on your first visit, whether you use claude.ai/code or the desktop app.